"Reduce enabled skills" is one of two solutions that Anthropic's "The Complete Guide to Building Skills for Claude" gives for large context issues, where a skill seems slow or responses are degraded. The guide advises evaluating whether more than 20–50 skills are enabled simultaneously. It recommends selective enablement and suggests considering skill "packs" for related capabilities.